Whether an admin has to grant Azure admin consent when connecting the Claude Office add-in to Azure AI Foundry depends on how users authenticate. If each person signs in through Entra instead of sharing the resource key, consent on the Cognitive Services permission is required every time this keyless path is chosen. A deployment built on the resource's API key can go without consent, with one exception: adopting per-user config brings the requirement back. The `claude-for-msft-365-install` plugin's setup guide sets out this rule for its Foundry path.